**Q: I'd love to find out which of our production Claude conversations break thinking, but I can't risk changing behavior. Is there a dry-run mode?**

Effectively, yes, where the preserved-thinking check isn't enforced by default. Send the beta header alone and leave the `drop_block`/`error` field unset. Requests with edited history then return `thinking_mismatch_allowed` entries. Logging them finds the edits without changing what the model receives, which makes this a useful pass before replaying test traffic.

Treat the count as a lower bound on what `drop_block` would remove. This record-only pass doesn't work on the 5.6 models, Claude Fable 5.2, Claude Mythos 5.2, or Claude Mythos 5.1 on the Claude API, Vertex and Foundry. There the check is enforced by default and the header alone still gets a 400.